**Q: Once the agent from the re:Invent 2025 long-horizon coding demo is running on AWS, how would I see what it's doing? Is any monitoring built in, or do I wire it all up myself?**

Some monitoring comes with the stack. The AWS CDK code in the archived anthropics/riv2025-long-horizon-coding-agent-demo repository creates three observability pieces, as its infrastructure README describes. A CloudWatch log group collects the container logs, and its retention period is configurable through the `logRetentionDays` option, which defaults to `7`. CloudWatch alarms raise alerts on CPU utilization and on memory utilization. Container Insights supplies detailed metrics for ECS, the container service on which the demo's Claude Code Agent runs.